An Entra app registration used with a Claude Desktop bootstrap server, the HTTPS endpoint that returns each user's configuration, can fail at sign-in if it lacks an Application ID URI. That value is set in the registration's **Expose an API** area. A missing URI is the first thing to check when Entra answers with "resource principal not found", the message attached to error code `AADSTS500011`.